The network group at a game studio has just connected its VPC to Claude Platform on AWS through AWS PrivateLink. A developer on the dialogue-generation tool sees `com.amazonaws.us-east-2.aws-external-anthropic` in the ticket and prepares to paste it into every script as the new address.

No edit is needed. That string is the endpoint service name, in the format `com.amazonaws.{region}.aws-external-anthropic`, and it is used for creating the interface VPC endpoint. The base URL's hostname is a different string, `aws-external-anthropic.{region}.api.aws`, and it doubles as the service's private DNS name. When private DNS is enabled on the interface endpoint, that hostname resolves to the endpoint from inside the VPC. SDK clients and cURL commands therefore keep their existing base URL. The useful thing for the developer to confirm is that private DNS was turned on.